The split structure in the claude-api skill's eval hill-climbing workflow depends on how many cases the eval has. The guideline is to pick the lightest structure that gives a trustworthy held-out number, meaning a score from cases the transcript-reading analyzer never opened. The default is train/test. A small set, or a cross-case metric such as ranking, is not split, and its per-round scores are labelled directional. A large set of about 150 or more cases can optionally add a validation slice.